**Q: Affinity plugin for Claude: anything for meetings, transcripts or fields?**

The Affinity plugin for Claude lists five tools in those areas. Meetings have two, `get_meetings` and `get_meetings_for_entity`, and transcripts have one, `get_transcript_fragments`. Entity fields are covered by `get_entity_fields` and `get_entity_field_values`. Each of the five names starts with `get_`, and the plugin's three create tools (`create_list_entry`, `create_note` and `create_reminder`) are named for other things. The Affinity listing in the Claude marketplace presents meeting preparation as one of the plugin's uses and says every meeting logged by the user's firm is available directly in the conversation.